**Q: Who runs the Model Context Protocol project? Names, please.**

The Model Context Protocol (MCP) has two current Lead Maintainers, who hold final decision authority:

- David Soria Parra
- Den Delimarsky

The six people listed as current Core Maintainers, who drive the overall project direction, are:

- Peter Alexander
- Caitie McCaffrey
- Kurtis Van Gent
- Clare Liguori
- Paul Carleton
- Nick Cooper

The two roles are linked. Lead Maintainers are part of the Core Maintainer group, and they appoint and remove Core Maintainers. Each of these people holds the role as an individual, since MCP membership is associated with the person and not their employer.